Microsoft Foundry offers Claude's web fetch tool with version support that varies by hosting. Azure-hosted deployments accept only `web_fetch_20250910`, the basic version, so dynamic filtering, response inclusion and cache bypass are unavailable on them. Anthropic-hosted deployments support all versions, up to the latest, `web_fetch_20260318`. A Python tool entry suited to an Azure-hosted deployment:

```python
tools=[{"type": "web_fetch_20250910", "name": "web_fetch"}]
```